**CoinDesk Data & Indices Connector**

The CoinDesk Data & Indices Connector is a Claude marketplace entry that supplies market data on digital assets. It appears in the marketplace under the short name "CoinDesk", with the tagline "Access Live & Historical Crypto Data, Indices". The connector provides two kinds of data: real-time figures and historical records. According to its listing, this data is powered by institutional-grade infrastructure, and the listing page offers an "Add to Claude" link.